**Q: I'm building an agent with the Claude Agent SDK and want cost numbers I can trust during development. What do people usually get wrong?**

Accurate tracking in the Claude Agent SDK has to account for three things. First, the `output_tokens` count on assistant messages is a placeholder, so the real output count must come from result messages. Second, a conversation that fails partway still consumed tokens up to the failure, so error results belong in your totals alongside successful ones. Third, cached tokens are priced differently from ordinary input: creating cache entries costs more than standard input, and reading them costs less.

Even with all three handled, `total_cost_usd` remains a client-side estimate. It suits development insight and approximate budgeting, but you shouldn't bill end users or trigger financial decisions from it.